**Does the CMS Coverage integration for Claude need anything underneath it to work? I assumed the Medicare policies got loaded into Claude somehow.**

The integration depends on Claude's ability to use remote connectors. You connect Claude to the CMS Coverage server, and the connector retrieves Medicare Part B policy data through the CMS Coverage API v1 from the official repository of the Centers for Medicare & Medicaid Services.

In the Claude app, an individual user makes that connection under Settings > Connectors by finding "CMS Coverage" and clicking "Connect". Connecting also means you agree to abide by any third-party license agreements that govern the returned data.